# How to approve a blocked action from the terminal in Claude Code

Auto mode lets Claude Code work without routine permission prompts by sending tool calls through a classifier, which blocks what it judges irreversible, destructive, or aimed outside your environment. When it blocks something you wanted, a terminal session lets you approve the action afterwards from the **Recently blocked** tab.

1. Run `/permissions` in the session to open the permissions dialog, then select **Recently blocked**.
2. Highlight the action's row and read the command or input that appears below the list. In screen reader mode, every command and input comes before the list instead.
3. Press `r` to approve the action and let Claude retry it.
4. Press `Esc`. This closes the dialog and applies the approval.

In step 2, base your decision on the command or input itself. The row's description was written by Claude or by the tool, so it is not the thing to go by.

What happens after `Esc` depends on what Claude was doing when you opened `/permissions`. If Claude was idle, it continues and may retry the action. If it was still working, wait until it finishes and then send a message so that it can retry. Should no retry follow, name the action in your next message.

An approval on this tab adds no permission rule. The retried action passes through auto mode's check a second time and can be blocked once more. For a command that should go through from now on, add an `allow` rule.